**Q: New to agents here. What exactly do tools take up in Claude's context window? Only their output?**

Output is half of it. On the Claude API, tool use consumes the context window (the tokens available for a conversation) from two sources:

- **Tool definitions**, the schemas describing the tools Claude can call. More tools loaded means more context used upfront.
- **`tool_result` blocks**, which carry each tool call's output back to Claude. These accumulate in the history turn after turn.

Either source can become a problem. A long-running agent with many tools, or one that takes many turns, can exhaust its available context before the task is complete. Tool search, programmatic tool calling, prompt caching and context editing address this at different points in the pipeline.